**The `auth=` parameter on Managed Agents vault credentials**

`auth=` is the parameter of `client.beta.vaults.credentials.create` (Python SDK) that describes how a Claude Managed Agents credential authenticates to its Model Context Protocol (MCP) server. It handles two shapes. One is a static bearer token; the other is a full OAuth flow with refresh, for services that require it. The static shape looks like this, with `GH_TOKEN` holding a GitHub personal access token:

```python
auth={
    "type": "static_bearer",
    "mcp_server_url": "https://api.githubcopilot.com/mcp/",
    "token": GH_TOKEN,
}
```